# Questions from a first eval run on an app that reads screenshots

These answers are for a developer starting to hill-climb a Claude-powered app that takes screenshots as input. Hill-climbing means running a fixed eval, changing the app, running it again and repeating until the score stops moving or the budget runs out.

**What gets run before anything is changed?**
The baseline. The unmodified app is run across the full eval set at the chosen rep count (the number of times each prompt is repeated). The result is recorded in two places: the `baseline/` directory and `_state.json`.

**The traces are enormous and full of unreadable characters. Why?**
The runner is probably writing screenshots into the trace text as raw base64. That bloats the file and renders as noise. Each image or binary payload belongs in its own sidecar file, with a markdown reference placed at the point in the turn where it appeared. An image uses this form:

```
![](<path from flow root>)
```

Any other kind of payload gets a link. The report then shows a thumbnail, and the analyzer, which is the subagent that reads traces and proposes changes, can still open the real file.

**Would a short marker be simpler?**
A bare placeholder such as `<[binary: 12kB]>` is a fallback, reserved for a payload that isn't worth keeping. Anything else goes in a sidecar file.

**Can the results be viewed this early?**
Yes. The report builder, full or lite, runs on a flow directory that holds a single variant, meaning only `baseline/` or no `_state.json` yet. The full viewer then shows just the Evals and Transcripts tabs. A missing Summary tab is expected at this stage, since it hides itself until a second variant exists to compare.